**Projects missing on a second computer**

Opening the same app on a laptop and not seeing the projects made on a desktop doesn't mean that anything was lost. The earlier projects remain on the machine where they were created. This is intended behavior of the retired Claude Science desktop app, which stores work locally on whichever computer has it installed, so every computer begins with a separate set of projects.